The AI Code Reviewer is one of the agents that ABC Legal, a U.S.-based legal document delivery company, runs in its Claude Managed Agents fleet. It reviews every pull request across four codebases. Its multi-model analysis looks for security bugs, performance regressions and credentials that have been committed. ABC Legal's engineers now wait for the agent's review before they merge.